A university lecturer is coding a quick quiz for online classes. She worries that a student who clicks twice will be counted twice, and she wants results as both counts and percentages.

In the sample poll app from the Zoom plugin's In-Meeting Apps guide (Anthropic's knowledge-work-plugins repository), votes go into an object keyed by the `participantId` read from `zoomSdk.getMeetingContext()`:

```javascript
async function submitVote(optionIndex) {
  const context = await zoomSdk.getMeetingContext();
  currentPoll.votes[context.participantId] = optionIndex;
  broadcastPollState();
}
```

Because each participant ID holds one value, a second click under the same ID replaces the first. The sample calls `broadcastPollState()` after recording a vote and also after creating a poll, though it doesn't define that function. For results, it counts the votes matching each option and divides by the total number of votes:

```javascript
percentage: (counts[i] / Object.keys(currentPoll.votes).length * 100).toFixed(1)
```

Each option comes back with its count and a percentage to one decimal place.